Taking a folder out of a Cowork project doesn't always cut scheduled work off from it. In Claude Desktop deployed with an organization's own model provider, scheduled tasks that Claude set up in the project stop using a removed folder, but one whose first folder it was goes on using it. To check whether a one-time task's run is waiting for the user, still going or failed, look at the project's list of scheduled tasks. The last run of an active repeating task is reported there too if the project coordinator is on.